A sports statistics site has an agent that rebuilds league tables every few hours. The developer flips a tool setting on the recurring job while a rebuild is underway, watches the live session, and sees no difference.

Nothing is broken. The job is a scheduled deployment in Claude Managed Agents (beta), which starts agent sessions on a cron schedule, and the setting is `async_tools`, which controls whether those sessions run with async tools. Each session copies the value when it starts, so a change applies from the next run. The update in the Python SDK looks like this:

```python
client.beta.deployments.update(
    deployment.id,
    async_tools={"type": "enabled"},
)
```

The rebuild in progress keeps the value it began with, and the following one picks up the new value. Async tools can add runtime and token costs to each run, which matters for a job that fires several times a day.